Will a company that swaps Amazon Bedrock for Claude Platform on AWS keep retiring its AWS commitment? Yes, AWS commitment retirement is one of three items the migration leaves alone. The invoice still comes from AWS, and requests can still be authenticated through AWS IAM with SigV4. What shifts is the channel through which charges are billed: instead of a native AWS service, it becomes AWS Marketplace.